**Does the choice of memory or Postgres store change how many workflow agents can be active together on self-hosted Claude Managed Agents?**

It changes the ceilings, while the defaults are the same. Two settings are involved. `workflows.max_live_threads` covers all of one session's dynamic workflow runs and defaults to `128`. `workflows.max_live_threads_per_run` covers a single run, defaults to `64`, and makes extra agents wait.

With `store.backend: memory`, both top out at `128`. The session-wide setting is therefore already at its maximum, and the per-run setting can at most double. With `store.backend: postgres`, each of them can go up to `2000`. Both have a minimum of `1` on either store, so lowering them is always possible.